**We extract fields from invoices and want the results checked before they land in a table. Does a multiagent session in Claude Managed Agents suit that?**

It does, as a pipeline of different specialists. In Claude Managed Agents (beta), a multiagent session lets a lead agent delegate to other agents that share its container filesystem. Give the first stage to a fast extractor, for example on Claude Haiku 5.5 (`claude-haiku-5-5`), which writes one JSON file per input document. A verifier then compares each JSON file with the invoice it came from. The lead applies the corrections and saves the final table in `/mnt/session/outputs/`.

Each agent runs in a thread that cannot see the others' conversations, so every delegated task must include its input and output paths.